**Decision guide: auto mode in Claude Code as of 2.1.281**

In Claude Code's auto mode, a classifier reviews actions and can handle permission prompts that would otherwise reach you. Version 2.1.281 (September 23, 2026) affected four decisions about it.

**Is auto mode worth turning on?** Run `/insights`. The release added an auto mode recommendation there, which estimated how many permission prompts auto mode could have handled in your recent sessions.

**Should the classifier run server-side or locally?** The release extended `CLAUDE_CODE_AUTO_MODE_SERVER` so that it also applied on a direct Anthropic API connection.

| Value | Effect |
|---|---|
| `1` | Opted in to the server-side classifier |
| `0` | Opted out; the local classifier then counted toward usage |

**Which commands does server-side review cover?** Where the review ran server-side, 2.1.281 made read-only shell commands and sandboxed shell commands wait for it too. They were blocked when the review flagged them, so being read-only or sandboxed did not exempt a command.

**Should the dangerous `rm` prompt time out?** In auto mode and under `--dangerously-skip-permissions`, the prompt began waiting 2 minutes for an answer. It then denied the command and gave a rewrite hint, so that unattended sessions kept going. Keep that behavior for sessions that nobody watches. If you do not want the timed denial, turn it off:

```bash
export CLAUDE_CODE_DISABLE_DANGEROUS_RM_TIMEOUT=1
```